Lena, a human resources director at a food manufacturer, has sixty submitted items and room for far fewer in the all-staff recap. She needs a basis for choosing which ones stay.

Five priorities are set out for Claude in the company newsletter guide, a file in the internal-comms skill of Anthropic's anthropics/skills GitHub repository. The guide says to focus on company-wide impact (not team-specific details), announcements from leadership, major milestones and achievements, information that affects most employees, and external recognition or press. The newsletter it describes is read by the entire company and runs to roughly 20-25 bullets.

Lena can hold each submission against those five. A leadership announcement, a major milestone or an article about the company matches a priority, while a detail of one team's work does not.